# Plugins and connectors compared: two Admin API resources that a compliance key can read

Not everything that a Compliance Access Key can read is part of the Compliance API. Two groups of Claude Enterprise data are served by the Admin API instead. An organization's plugins and plugin marketplaces belong to the Plugins API. Its connectors, along with members' requests for connectors, belong to the Connectors API.

Both open their read endpoints to the same credential under the same two conditions: the Compliance API is turned on, and the Compliance Access Key holds the `read:compliance_org_data` scope. With those conditions met, the key calls the read endpoints directly.

| | Plugins API | Connectors API |
| --- | --- | --- |
| Parent API | Admin API | Admin API |
| Covers | Plugins, plugin marketplaces | Connectors, connector requests, request blocks |
| Compliance key scope for reads | `read:compliance_org_data` | `read:compliance_org_data` |
| Choosing an organization | `organization_id` query parameter | `organization_id`, with the same behavior |

Three details set limits on an integration that uses them.

**Availability.** The Connectors API is in beta for Claude Enterprise organizations. An organization with HIPAA readiness enabled can't use it.

**The beta header.** Each Connectors API request needs `anthropic-beta: ce-connectors-2026-09-16`. When the header is absent, the endpoints answer 404 Not Found, so a client that forgets it sees what looks like a wrong path.

**Rate limits.** Plugins API reads are counted against the Admin API's rate limits even though a Compliance Access Key authenticates them. They don't draw on the Compliance API's limits. A job that pages through plugin versions should therefore be paced against the Admin API's allowance, whichever budget the team's compliance exports are planned around.